Giving Claude the bash tool from a Go program means adding one entry to the `Tools` field of the message request. In the Anthropic Go SDK, entries in that slice are tool unions, structs where a single `Of`-prefixed field selects the kind of tool. For bash, the tool type string is `bash_20250124`, the name is `bash`, and the field to fill is `OfBashTool20250124`.

```go
params := anthropic.MessageNewParams{
	Model:     anthropic.ModelClaudeOpus5_6,
	MaxTokens: 1024,
	Messages: []anthropic.MessageParam{
		anthropic.NewUserMessage(anthropic.NewTextBlock("hello")),
	},
	Tools: []anthropic.ToolUnionParam{{
		OfBashTool20250124: &anthropic.ToolBash20250124Param{
			Type: "bash_20250124",
			Name: "bash",
		},
	}},
}
```